`API_FORCE_IDLE_TIMEOUT` overrides Claude Code's body idle timeout, which aborts a streaming model response once 5 minutes pass without any bytes arriving. A value of `0` turns the timeout off, and a value of `1` keeps it on for every provider. Claude Code's stream watchdogs are a separate mechanism that runs independently of this variable, so they still abort a long silent pause when the value is `0`.

```bash
export API_FORCE_IDLE_TIMEOUT="0"
claude
```